The project board for a pitch-rehearsal coaching app lists "update the in-app privacy badge" as the first card in its no-retention rollout. That card belongs last. For zero data retention (ZDR) offered to end customers on Claude Platform, the order is fixed:

1. Check that ZDR access is on for the models that the company's terms cover.
2. Mark each eligible end customer on their user profile.
3. Move those customers' traffic to the workspace with ZDR.

A badge tells a customer that ZDR applies, and end customers must not be told that until four things are true: access is on, the company has recorded that the customer is eligible, the customer is marked, and the customer's traffic has moved. The developer can tie the badge to those four conditions for each client.